**I remember GC AI claiming it cut outside counsel bills by 21%. Am I remembering that correctly?**

Two numbers have been swapped there. The reduction in outside counsel spend, the money a company pays external lawyers, was 14%. The 21% figure refers to accuracy: GC AI showed 21% greater accuracy on legal tasks compared to general-purpose AI tools without legal workflow structuring. Both results come from the same structured survey of more than 100 active customers of GC AI, the Claude-powered platform for in-house legal teams, as reported in Anthropic's case study. The case study links the lower outside counsel spend to teams handling more work internally.